Claude requests a tool by returning a `tool_use` content block, and the MCP (Model Context Protocol) client then has to execute that request on the server. A Python client picks those blocks out of the Messages API response and forwards each block's name and input. In the MCP Python SDK (2.4.0 or higher), the `Client` method for this job, which also checks the returned result against the declared schema, is `call_tool`:

```python
for tool_use in (content for content in response.content if content.type == "tool_use"):
    result = await client.call_tool(tool_use.name, tool_use.input)
```